**Two ways to ask TRES for DeFi positions, compared**

The TRES GraphQL API can return a wallet's DeFi positions through the `positions` sub-field of the `internalAccount` query or through the dedicated `getStatelessWalletsPositions` query. The `tres-asset-balance-validation` skill in the TRES Finance plugin for Claude Code tells Claude to avoid the first and use the second.

| | `positions` on `internalAccount` | `getStatelessWalletsPositions` |
|---|---|---|
| Data returned | All historical snapshots, possibly 3000+ entries per wallet | Current positions only |
| Warning in the skill | Will time out or exceed token limits | Returns empty results without `application` |
| Used by the skill | No | Yes |

A related warning concerns large organizations, for which `internalAccount` times out when it requests both `balances` and `positions`. The skill splits the work in two, and its first query fetches only wallets and balances.

The dedicated query has two required parameters: `walletIdentifiers`, an array of wallet addresses, and `platform`, an enum value such as `ETHEREUM`, `POLYGON` or `ARBITRUM`. A third parameter, `application`, filters by protocol. Although the skill lists it as optional, it says always to specify it.

```graphql
query {
  getStatelessWalletsPositions(
    walletIdentifiers: ["0x..."],
    platform: ETHEREUM,
    application: "aave-v3"
  ) {
    walletIdentifier
    displayName
    positionType
    platform
    children {
      symbol
      amount
      assetIdentifier
      fiatValue
    }
    fiatValue
    id
  }
}
```

Other example values for `application` are "verse", "lido", "merkl", "uniswap-v4", "sablier", "ethena", "stakewise", "quickswap", "steer", "yieldnest" and "morphoblue".